**Q: Is it true that even the summary of an ip-legal infringement triage refuses to say who wins?**

Yes. In the infringement-triage skill of Anthropic's claude-for-legal repository, the memo's summary is a table listing each factor with a flag and a direction, meaning whether it favors the senior party, the accused, or is mixed:

```markdown
| Factor | Flag | Direction (senior / accused / mixed) |
|---|---|---|
| [factor 1] | [note] | [direction] |
```

The conclusion line below it reads "This skill does not conclude" and says attorney judgment is required before acting. The template also warns that acting on a triage without attorney review is how companies end up on the wrong side of fee awards, Rule 11 sanctions, declaratory-judgment actions and enhanced damages.